For her translation agency's agent, Ingrid wrote a small Python dictionary with `save` and `load` methods to hold glossary decisions between sessions. Correcting one term means overwriting a whole value, and she has no way to group notes by client or rename them.

The Claude API already provides memory natively as the `memory_20250818` tool, and its interface is files rather than key-value pairs. Claude can create, read, update and delete files in a memory directory that persists between sessions. The six commands are `view`, `create`, `str_replace`, `insert`, `delete` and `rename`, so one glossary term can be replaced in place, a line can be inserted at a chosen position, and a file can be given a new name. The tool is client-side: Ingrid still writes the file backend that executes these commands in her application.